Trail descriptions for a hiking guide app live on the server as plain text files. Until now the PHP backend has read each one into a variable and pasted it into the prompt, and the developer would rather hand Claude the file and keep a reference to it.

The Files API on Claude Platform does this. In the Anthropic PHP SDK (0.43.0 or later, no beta header), import `Anthropic\Core\FileParam`, the SDK's wrapper for upload data. Open the file, wrap the handle with `FileParam::fromResource()`, state the content type, and pass the result as `file:`.

```php
use Anthropic\Core\FileParam;

$file = $client->files->upload(
    file: FileParam::fromResource(fopen('ridge_trail.txt', 'r'), contentType: 'text/plain'),
);
```

The returned object carries `$file->id`, which identifies the uploaded file. The app stores that value beside the trail record and uses it when a message needs the description. The wrapper is required for a handle: a bare `fopen()` result raises a `TypeError`.